**Q: We have strong engineers and an old codebase that needs replacing. Isn't technical skill all we need to get a modernization project right?**

Not according to Anthropic's guide The Code Modernization Playbook. Chapter 07, "Getting started with code modernization," says that successful modernization requires more than technical expertise: it also demands strategic planning and an honest assessment of what the organization is capable of. Before starting a transformation initiative, the guide says, an organization must understand three things: its current state, its available resources and its potential roadblocks. The purpose of that groundwork is to make sure the effort delivers meaningful business value rather than creating additional technical debt.